When a solver presses "I'm stuck," a crossword helper on Claude Fable 5.1 sends a nudge meant for that reply only and adjusts a setting at the same moment. Its developer packed the nudge, `clear_at: "next_user_message"` and `output_config` into one system message, and the Messages API rejected it with a 400 error:

```text
messages.3: output_config is not permitted on a turn-scoped system message (clear_at: 'next_user_message')
```

A turn-scoped system message renders until the next user message and carries text only. The fix is two messages. The nudge stays turn-scoped:

```json
{
  "role": "system",
  "clear_at": "next_user_message",
  "content": "Reveal one letter, not the whole answer."
}
```

The `output_config` moves to its own `role: "system"` message with `clear_at` omitted. Turn-scoped messages are in beta, so the request needs the `mid-conversation-system-clear-at-2026-08-21` header.